**I assumed the Common Room weekly prep brief relies mainly on web news and only uses Common Room data as a supplement. Is that how it works?**

It's the other way around. In the Common Room plugin's `weekly-prep-brief` skill, the news search is a recency check for each company, and it is secondary to the Common Room data. Claude is told to search `"[company name]" news` for the last 7 days and, when an attendee is an executive, to search that person's name for recent posts or interviews. Only noteworthy findings go into the brief, such as funding, leadership changes or major press.